# Code review: a Claude Code launcher script that loses its plugins

The script under review starts Claude Code in two ways, and its author reports missing plugins in both.

```shell
# interactive
claude --setting-sources user --add-dir ../pr-worktree/shared

# one-shot
claude -p "format the changed files"
```

**`--setting-sources user` hides the added directory's settings.** This flag selects the setting sources to load; without it, the CLI has `user`, `project`, and `local` on. With `user` alone, neither settings file in the added directory is read. An `enabledPlugins` value of `true` in `.claude/settings.json` needs `project`, so pass `user,project`. In `.claude/settings.local.json` it needs `project` and `local` together, so pass `user,project,local`.

**The path points into a pull request worktree.** Such a directory can be skipped even after you trust it. Use the main checkout's copy. Save trust for that copy, which v2.1.319 and later check, by starting a session in it and accepting the workspace trust dialog, or by setting the trust key yourself if the dialog never shows.

**The one-shot run relies on an uninstalled plugin.** The project enables a plugin that an already added git marketplace lists as `./plugins/formatter` in its `marketplace.json`. `CLAUDE_CODE_SYNC_PLUGIN_INSTALL=1` loads it for a single `-p` run. In a session, `/reload-plugins` loads it for that session only.

**A plugin with an external source follows another rule.** Claude Code fetches one only when user settings, a `.claude/settings.local.json` untracked by git, `--settings`, or managed settings set it to `true`.

Revised, with the `true` in `settings.json`:

```shell
claude --setting-sources user,project --add-dir ../main/shared

CLAUDE_CODE_SYNC_PLUGIN_INSTALL=1 claude -p "format the changed files"
```